An associate at a mid-sized buyout fund returns from a week of travel to an inbox full of brokers' write-ups on companies for sale. She needs a quick way to tell which ones match what her fund buys.

Anthropic's GitHub repository anthropics/financial-services has a skill for this job, `deal-screening`, in its private-equity vertical plugin. It quickly screens inbound deal flow against the fund's investment criteria. The inputs are CIMs (confidential information memorandums), teasers and broker materials. The skill does three things with them: it extracts the key deal metrics, runs a pass/fail framework against the criteria, and outputs a one-page screening memo.

That memo is draft analyst work product. The repository says that its contents are not investment advice and that outputs are staged for sign-off by a qualified professional, so the associate still reviews each result.